Before an SDK client can talk to Claude Platform on AWS, the Anthropic-run service reached through AWS, it has to know a region and a workspace. The client falls back to no default for either one. A developer supplies them as constructor arguments or in the environment, where the names are `AWS_REGION` for the region and `ANTHROPIC_AWS_WORKSPACE_ID` for the workspace ID. The Ruby client shows the constructor form:

```ruby
Anthropic::AWSClient.new(aws_region: "...", workspace_id: "...")
```